A setup script for a climbing gym's membership assistant needs to change the assistant's instructions. Its author holds two values, the assistant's identifier and its current revision, and is unsure which one goes where in the Java call.

For a Claude Managed Agents agent, the two values have separate places in the Java SDK's update pattern. The agent ID is the first argument of `client.beta().agents().update(...)`. The agent's current version goes on the `AgentUpdateParams` builder through `.version(agent.version())`, and the built object is the second argument.

```java
import com.anthropic.models.beta.agents.AgentUpdateParams;

var changes = AgentUpdateParams.builder()
    .version(agent.version())          // current version: on the builder
    .system("You answer membership questions for a climbing gym.")
    .build();

var result = client.beta().agents().update(agent.id(), changes); // ID: first argument
```

The call is in the beta namespace, and `agent` is the object that agent creation returned. Because versions are immutable, a change like this one creates a new version, available as `result.version()`.